# Compaction, model switching and the auto mode classifier in Claude Code 2.1.288

Three changes in Claude Code 2.1.288 (October 2, 2026) concerned long conversations and the models involved in them.

Compaction shortens a conversation that has grown long, and the auto-compact window is the setting that `/autocompact` saves for automatic compaction. The release changed `/autocompact` to store that window per model. A user who sets one window, switches to another model and sets a different one keeps both values, because each model holds its own setting across switches.

Auto mode relies on a client-side safety classifier that reviews the conversation in connection with tool calls. A conversation can become too long for this classifier to review. Before the release, that situation led to a prompt for every tool call, or to every tool call failing. Version 2.1.288 improved auto mode so that the conversation is compacted instead. A compaction in a long auto mode session can therefore come from the classifier's review limit.

The third change dealt with which model the client-side classifier uses. The `ANTHROPIC_DEFAULT_SONNET_MODEL` variable pins a model. From 2.1.288, the classifier ignored that pin when it names Claude Sonnet 5.5 or Opus 5.5, and used Claude Sonnet 5 in its place. The exception was reported for those two named models and for the client-side auto mode classifier.

In practice, a team that pins the variable to Claude Sonnet 5.5 should expect its client-side auto mode checks to run on Claude Sonnet 5, and a user who changes models should expect that model's own saved auto-compact window to apply.